**Q: Zero Data Retention is enabled for our org on Claude Platform on AWS, so every model is covered, right? I want to switch to Claude Opus 5.6.**

Not necessarily. A Zero Data Retention (ZDR) arrangement might leave some models out. Claude Opus 5.6 belongs to a group called Covered Models, and these require 30-day data retention unless your organization qualifies to use them under ZDR.

Before you switch, ask your Anthropic account representative whether your organization qualifies. If it does, you can use Claude Opus 5.6 under ZDR. If it doesn't, you can keep the workloads that depend on ZDR on a model that has no 30-day retention requirement.